# One MCP Registry listing, two installation methods

A server published to the MCP Registry, which is in preview and may see breaking changes or data resets before general availability, is described by `server.json`. Two top-level properties in that file say how the server is obtained. `remotes` lists URLs where a hosted server can be reached, and `packages` lists distributable packages, such as one on npm, for non-remote installation.

These properties are not mutually exclusive. A single `server.json` may carry both, so one listing covers remote and non-remote installation alike. The purpose is choice on the consuming side: an MCP host application reads the listing and picks the installation method it prefers.

An email server offered both ways has two sibling arrays:

```json
{
  "$schema": "https://static.modelcontextprotocol.io/schemas/2025-12-11/server.schema.json",
  "name": "io.github.username/email-integration-mcp",
  "title": "Email Integration",
  "description": "Send emails and manage email accounts",
  "version": "1.0.0",
  "remotes": [
    {
      "type": "streamable-http",
      "url": "https://email.example.com/mcp"
    }
  ],
  "packages": [
    {
      "registryType": "npm",
      "identifier": "@example/email-integration-mcp",
      "version": "1.0.0",
      "transport": {
        "type": "stdio"
      }
    }
  ]
}
```

The two entries state their transport in different shapes. In `remotes`, the transport is the entry's own `type` property, here `"streamable-http"`. In the npm entry under `packages`, it sits one level deeper, in a `transport` object whose `type` is `"stdio"`, next to `registryType`, `identifier` and `version`.

Adding a package leaves the rules for the remote side in force. The URL must be publicly accessible, and Streamable HTTP is the transport to use, since SSE is deprecated and an `"sse"` remote should be published only to support existing clients.